Henrik, an IT generalist at a publishing house, is listing the addresses Claude may call with the company's Google Cloud credentials when editors ask questions in Slack. His list has BigQuery, Cloud Storage, and the company's own site, `catalog.example.com`, which happens to run on Google Cloud.

He is filling in **Allowed Google hosts** on a Google Cloud identity in Claude Tag's federated agent access, which lets Claude use that identity in Slack channels. The field accepts three kinds of value: `googleapis.com` itself, a subdomain of `googleapis.com`, or a subdomain of `clients6.google.com`. Two of his entries are subdomains of `googleapis.com` and qualify:

```
bigquery.googleapis.com
storage.googleapis.com
```

The catalog site fits none of the three kinds, so Henrik leaves it off this connection.